**Q: Reviewing a driver for Claude's browser toolset. Any URL scheme I should make sure `navigate` rejects?**

Check for `javascript:`. In the browser toolset class (beta, Python and TypeScript SDKs), a `navigate` call with a `javascript:` URL runs script in the current page, and that holds even while the `javascript_exec` member is off. The `confirm` approval callable isn't a safeguard by default, since it sees the call as a `navigate`. A callable with this common shape returns true for it:

```python
GATED = {"javascript_exec", "file_upload"}

def confirm(context):
    if context.member not in GATED:
        return True  # navigate lands here
    ...
```

Your driver must refuse `javascript:` URLs. Anthropic's example handles them in the URL policy, the check that the SDK applies to `navigate` URLs, which refuses them before `confirm` runs.